# Worked example: Cowork data on a departing member's laptop

A member leaves a Claude Enterprise organization that has the HIPAA configuration applied. She used Cowork (local mode), which runs in Claude Desktop and stores task data on her Mac. The setting `cleanupPeriodDays`, the number of days an inactive task may stay, is at its default of 30. She signs out of Claude Desktop, she is removed from the organization, and the laptop sits powered off for two months.

**Are her tasks gone?** No. Neither removal from the organization nor signing out of Claude Desktop deletes Cowork data from the computer.

**Didn't the 30 days run out?** They did, but Claude Desktop only looks for tasks to delete after it starts and every six hours while it stays open. That check requires the app to be open, the tasks' owner to be signed in and switched to the organization, the computer to be online, and `cleanupPeriodDays` to be readable. This laptop was offline, nobody opened the app, and the owner had signed out. Any one of those keeps the tasks in place, as does a member staying switched to another organization.

**What would a completed check have removed?** It would have deleted tasks not run or opened in more than 30 days, starred and archived ones included. Task folders for background sessions that Dispatch created would have remained until an administrator deleted them.

**What removes everything?** The administrator can wipe the computer with the organization's device management tool.